# Administrator's rollout checklist for Claude Code 2.1.335 (December 3, 2026)

1. **Update self-hosted runners ahead of users' CLIs if you use Bitbucket.** This version began treating ssh.bitbucket.org as Bitbucket Cloud: sessions name bitbucket.org as their source, `--teleport` matches them, and OpenTelemetry repository attributes report bitbucket.org. A runner whose `--git-ssh-rewrite` lists only `ssh.bitbucket.org` or `altssh.bitbucket.org` clones over https if the CLIs update first. Since `--git-ssh-rewrite ssh.bitbucket.org` was extended to bitbucket.org sources, its key needs access to those repositories.

2. **Review the local MCP allowlist.** In organizations managed in Anthropic's Enterprise Admin Console, Claude Code started stopping local MCP servers when "Allow local MCP servers" is off, unless an admin's allowlist names them.

3. **Confirm required plugins.** The output of the command below gained `requiredByOrganization` for plugins the organization requires. The managed settings approval dialog also stopped appearing when an organization only enables a plugin.

   ```
   claude plugin list --json
   ```

4. **Decide on `disableWindowsBashCommandSplit`.** This Windows managed setting was added for tools that match command lines. On Pro and Max plans, `true` keeps Bash commands in one argument, and long commands may fail. It applies to v2.1.319 or later.

5. **Do not treat `/status` as proof of telemetry delivery.** Its Telemetry row was reworded to say what the session is set to send to the organization's collector, because Claude Code can't tell whether the data arrived.